File expiration in the Claude Files API is a lifecycle feature and not a guaranteed-deletion control. After a file's `expires_at` timestamp, its content is no longer retrievable through the API and is released from your storage quota. The underlying content may still be retained for a limited period for safety review before permanent deletion. To delete a file ahead of its scheduled expiration, use `DELETE /v1/files/{file_id}`.